Three of the most active people in Nadia's Model Context Protocol (MCP) interest group work at her company, so she suggests a quick internal call tomorrow to serve as the group's meeting.

That plan breaks two rules for MCP working group and interest group meetings. Every group meeting must be open to all community participants, with no closed or organization-internal meetings. Each one must also be published on meet.modelcontextprotocol.io at least 7 days in advance.

The schedule itself is flexible. There is no fixed cadence: Leads, called Facilitators in an interest group, set the frequency, format and duration. Nadia can ask her Facilitator to add a short extra session, provided it appears on meet.modelcontextprotocol.io with at least 7 days' notice and any community participant can attend.